Henrik maintains a tool for his game studio that shows what is attached to an agent session. Designers have asked for buttons to inspect, edit or remove a single attachment.

Each button maps to a method of the beta resource `client.beta.sessions.resources` in the Anthropic Python SDK. A single resource of a Managed Agents session lives at `/v1/sessions/{session_id}/resources/{resource_id}`, and three methods address that path.

```python
found = client.beta.sessions.resources.retrieve(resource_id, session_id=session_id)
changed = client.beta.sessions.resources.update(resource_id, session_id=session_id, **params)
removed = client.beta.sessions.resources.delete(resource_id, session_id=session_id)
```

`retrieve` uses GET and returns `ResourceRetrieveResponse`. `update` uses POST and returns `ResourceUpdateResponse`. `delete` uses DELETE and returns `BetaManagedAgentsDeleteSessionResource`. In these calls `client` is the SDK client, `params` holds request parameters, the resource ID goes first, and `session_id` must be given as a keyword.